Employees at a yacht charter company get an automatic "good news" message when their tool request in Claude Enterprise goes through. It fires for scripted approvals but stays silent when the owner handles a request by hand.

The notifier listens only for `admin_connector_request_resolved` in the Activity Feed. An owner approves a request in claude.ai by adding the connector, and that normally records just one activity, `mcp_server_created`. No resolved activity should be expected.

Listening for `mcp_server_created` covers both routes, because it is also recorded when an Enterprise Admin API key's approval adds the connector. Such an approval records `admin_connector_request_resolved` with `decision` set to `approved` as well, so a notifier watching both should avoid sending twice.

The feed requires `read:compliance_activities` or `read:org_audit`. Key approvals use the Connectors API, a Claude Enterprise beta unavailable with HIPAA readiness enabled.